The privilege-log-review skill, in Anthropic's claude-for-legal litigation-legal plugin, reserves the confidently not privileged state (❌) for unambiguous cases. These are documents with no attorney involved anywhere; business advice with a lawyer merely CC'd, because copying legal does not create privilege; underlying facts, which are not privileged although communications about facts can be; a copied third party clearly outside privilege, which breaks confidentiality; and independently non-privileged attachments. If the case is close, for instance the third party might be an agent or the CC might be a legal request, the entry is treated as uncertain and flagged.